Claude Opus 4.8's system prompt for claude.ai and the Claude apps is public. Anthropic posts it among the system prompts release notes of the Claude Platform documentation, and the link https://platform.claude.com/docs/en/release-notes/system-prompts/overview#claude-opus-4-8 points to the part that belongs to this model. The text shown there is the prompt that Claude Opus 4.8 uses in two places: the claude.ai site and the Claude apps. Claude Opus 4.8 is a legacy model that was released on May 28, 2026, and remains available.